A platform engineer listed a folder for Claude's form attachments but never created it, and none of the uploads went through. His idea for a fix is to let the agent's shell tool make the folder and fill it with links to files elsewhere on disk.

`BetaNodeFilePolicy`, the file check shipped with the beta browser toolset (`browser_toolset_20260801`) in the Anthropic TypeScript SDK, rules that out on three counts. The directories in `uploadRoots` have to exist beforehand, since a missing root grants nothing. Any symlink inside a root must be relative and must stay within that same root. And nothing the model can reach, his shell tool included, should be able to write to the roots: the check runs only once, before the driver opens the file.

He should create and fill the folder himself before the run, with write access kept away from the model's tools.